An administrator may want to control Claude Desktop's update policy, restart window or network proxy through MDM while leaving the rest of a device's configuration in place. That works when the MDM profile or registry policy contains nothing but app-behavior keys. Users can still edit the configuration window, and local, bootstrap server and Enterprise Admin Console values keep applying. Two limits remain: certain keys come only from the profile, and the presence of the profile alters some device behaviors anyway.